Someone who needs to set up Vertex AI and make a request to Claude will find those steps at the start of Claude Academy's "Claude with Google Cloud's Vertex AI" course. The same group of lessons goes on to multi-turn conversations, system prompts and temperature, then to streaming responses, controlling the model's output and working with structured data. All of this, beginning with a lesson on accessing the API, belongs to the module named "Accessing Claude with the API".